**Case study: three agents, one refusal each**

Three agents call claude-opus-5-6 on the Claude API with fallback credit (beta, header `fallback-credit-2026-07-01`). Suppose each one is refused and receives a token to send with its retry to a fallback model. A retry comes in two forms: the original request resent, or the request with the refusal's assistant content appended so that the partial response continues.

**The extractor** sets `output_config.format` and uses no server tools. Its appended retry is rejected because that form is unavailable for requests with `output_format` set. Resending the original body redeems the token. A `tool_choice` of `any` or `tool` leads to a parallel error with the same repair. So does an appended partial response that doesn't match or isn't accepted, which shows up as a body mismatch and is fixed by keeping the token and leaving out the assistant message.

**The researcher** ran server tools before the refusal and set neither an output format nor a forced tool. Resending the original request returns:

```text
fallback_credit_token: this token must be redeemed by continuing the partial response (append the assistant content from the refusal)
```

It switches to the appended form and then gets a mismatch error. Its history builder turns out to remove thinking blocks, which is a cause to check whenever the bodies appear equal and the API disagrees.

**The report writer** ran server tools and also set an output format. The server tools require continuing, and the output format rules continuing out, so both forms fail and the token is discarded. A retry without it repeats the server tool runs and their charges. The agent therefore passes the cost or the error back to its caller.